A data engineer lets a coding agent run scripts on her laptop and has limited it to a handful of websites. She wants to know whether anything examines what the scripts actually send to those sites. With Anthropic Sandbox Runtime (srt), the answer is no. srt is a tool that enforces filesystem and network restrictions on processes at the OS level, and its network filtering works by restricting the domains that a sandboxed process may connect to. Beyond that, it does not inspect the traffic passing through its proxy. The decision about trust therefore rests with her: users are responsible for putting only trusted domains in their policy. She reviews each entry of `allowedDomains` in `~/.srt-settings.json` and keeps only the domains she trusts.

```json
{
  "network": {
    "allowedDomains": ["anthropic.com"],
    "deniedDomains": []
  }
}
```